The `anthropic-version` header on the Claude API's Disable API Key endpoint is an optional string. That endpoint, `POST /v1/organizations/api_keys/{api_key_id}/disable`, is a beta organization endpoint that turns an API key off until it is enabled again. A curl request that includes the header passes it with this option:

```bash
-H 'anthropic-version: 2026-10-21'
```